# Code Review: Rendering Task Tool Output in a Python Agent SDK App

The submitted helpers format results from the Claude Agent SDK's Task tools in Python. (Those tools are on by default only for Claude Opus 4.7, Claude Sonnet 4.6, Claude Haiku 4.5, and earlier models in Claude Code v2.1.268 and later; other models require opting in.)

```python
def created(output):          # TaskCreate
    return output["task"]["description"]

def detail(output):           # TaskGet
    return output["task"]["subject"]

def removed(output):          # TaskList
    return [t for t in output["tasks"] if t["status"] == "deleted"]
```

**`created`: the key may be absent.** `task.description` is optional. It requires Python Agent SDK 0.2.177 or later, and also Claude Code v2.1.317 or later if you set the `cli_path` option. Read it when present, and otherwise use the streamed `tool_use` input, meaning the arguments Claude sent in the call.

**`detail`: missing tasks crash it.** `TaskGet` returns `task` as `None` when the `taskId` is not found. A found task has `id`, `subject`, `description`, `status`, `blocks`, and `blockedBy`.

**`removed`: the filter never matches.** `"deleted"` is a value that `TaskUpdate` accepts for its `status` input, alongside `"pending"`, `"in_progress"`, and `"completed"`. `TaskGet` and `TaskList` report only those last three. Remove this helper.

A further note for the list view: `TaskList` takes `{}` and gives each entry `id`, `subject`, `status`, `owner`, and `blockedBy`. `owner` can be None, and there is no `description` or `blocks`, so those must come from `TaskGet`.

```python
def created(output, tool_input):
    task = output["task"]
    return task.get("description") or tool_input["description"]

def detail(output):
    task = output["task"]
    return task["subject"] if task else "not found"
```